What a product actually ships can drift from the components that a design team has on record. Claude can check for that drift during a pattern consistency audit in Claude Cowork by starting from the team's known components and then examining the live product. To enable this, the user puts their reference list of components in the working folder that Claude has been pointed at.